A video editor built a local server that lets Claude read clips from her project folder and launch a conversion program. A friend reviewing the code asks what stops a request from reaching outside that folder or starting some other program. She assumed the packaging settings handled it.

They don't. With MCPB, the format for bundling a local MCP server with its runtime, nothing restricts the server at the platform level. The build-mcpb skill of the mcp-server-dev plugin therefore says every path must be validated and every spawn, meaning each launch of another process, must be allowlisted.

The MCPB manifest offers no filesystem or network scoping, so she has to build it herself in her tool handlers. In practice, the handler that reads clips checks each path and refuses to escape the configured root folder, and the handler that runs the converter starts only programs on an approved list.